**Go, Claude API: how do I separate the reasoning from the final answer in a response?**

Loop over `resp.Content` and use a type switch on `block.AsAny()`. In the Anthropic Go SDK, reasoning arrives as `anthropic.ThinkingBlock` values, whose text is in the `Thinking` field. The answer arrives as an `anthropic.TextBlock`, whose text is in `Text`. Thinking blocks precede the text block.

```go
resp, err := client.Messages.New(context.Background(), params)
if err != nil {
    log.Fatal(err)
}
for _, block := range resp.Content {
    switch b := block.AsAny().(type) {
    case anthropic.ThinkingBlock:
        fmt.Println("[thinking]", b.Thinking)
    case anthropic.TextBlock:
        fmt.Println(b.Text)
    }
}
```

Here `params` is your `anthropic.MessageNewParams`. On Fable 5/5.1/5.2, Mythos 5/5.1/5.2, Opus 4.7+ and Sonnet 5+, `b.Thinking` is empty unless the request sets `Display: anthropic.ThinkingConfigAdaptiveDisplaySummarized` on `ThinkingConfigAdaptiveParam`.